**Running Anthropic's sample Claude Tag gateway, and agents get 403. The log prints their subjects, so can I paste them all into the config?**

Check each one first. By default the sample accepts only subjects listed under `principals` in `config.yaml`; an unlisted agent gets 403 and its full subject is logged. Add a logged subject only if it starts with your **Subject prefix**, `wimse://identity.anthropic.com/org/<your organization ID>/agent/`. Leave out any that fail this test, and remove any already-listed subject that fails it.

To accept every agent in your organization instead, add an `organization_principals` entry keyed by your **Subject prefix**. With either setup, the **Control subject** (the reserved test identity for the console's connection check) still needs its exact `principals` entry.